**Q: How does the earnings-reviewer plugin's report back up its figures, say a revenue beat or a guidance raise?**

The sample citations in the plugin's earnings-analysis skill (Anthropic's financial-services repository) use numbered footnotes with hyperlinked document names. A beat/miss figure cites where the consensus came from, with its as-of date, and the dated earnings release:

```
Revenue of $2.45B beat consensus of $2.39B by $60M (2.5%)¹

¹ Bloomberg consensus as of market close November 6, 2024; Company earnings release November 7, 2024
  [Hyperlink "earnings release" to: https://investor.company.com/news/q3-2024-earnings]
```

A guidance change cites the earnings call with its date and the speaker's remarks, as in "Q3 2024 Earnings Call, November 7, 2024, CFO prepared remarks", plus the earlier call that gave the prior guidance. For a key metric, the sample cites the 10-Q page and the investor presentation slide: "Q3 2024 10-Q, page 23" and "Q3 2024 Investor Presentation slide 8".